Skill metadata on the Claude API has five fields, according to the Claude Cookbook tutorial of October 14, 2025 on Skills, the beta feature that packages instructions, code and resources for Claude. `skill_id` is the unique identifier, for example "xlsx" or "pptx". `version` holds a version number or "latest". `name` is the human-readable name. `description` states what the skill does. `directory` is the skill's folder structure.